Olga's catering staff worked through March 31, and their pay goes out on April 4. She isn't sure whether the cost belongs in March or in April.

This is the month-end straddle, addressed in the Books Sync reference of the payroll-prep skill in Anthropic's small-business plugin. The skill's reconciliation check verifies that the period a payroll entry lands in matches the pay date, not the period end, and that check is what catches a case like hers.

A period ending March 31 with an April 4 pay date posts to April cash. If the owner accrues, meaning she records wages in the month they were worked, it also posts to March wages. Since the result depends on how Olga keeps her books, the skill tells Claude to ask which treatment she uses rather than picking one.